**Running repository setup and maintenance through Claude Code hooks**

Repository setup and maintenance operations gained a dedicated hook event in Claude Code, Anthropic's agentic coding tool, with version 2.1.10. Users can fire it from the command line by passing `--init`, `--init-only` or `--maintenance`. The hook event that these three CLI flags trigger is named `Setup`.